`client_id=<IDENTITY_CLIENT_ID>` on an Azure managed identity token request selects one identity when the resource has several user-assigned ones. Azure recommends always specifying it. For Claude API federation, omitting it has two possible outcomes. With a system-assigned identity enabled, the request silently uses that identity, and the token then fails the `oid` (object ID) match in the Anthropic federation rule. With none enabled, the request fails outright as soon as a second user-assigned identity is attached.